`thinking` is an optional field of a Claude API `fallbacks` entry (`BetaFallbackParam`) that gives the thinking configuration for that fallback attempt. It accepts four configuration types or null. With the `server-side-fallback-2026-07-01` beta header, an entry that leaves the field out uses the request's `thinking` when the entry's `model` supports that thinking `type`.

```
thinking: optional BetaThinkingConfigEnabled or BetaThinkingConfigDisabled or BetaThinkingConfigBetweenTools or BetaThinkingConfigAdaptive or null
```